Three people on a logistics platform team want different things from their Slack alert channel. The manager wants a morning status. The engineer on call wants help with the alert that just fired. The night lead wants to hear only when something is new. They assume this takes three tools.

Claude Tag covers all three, because the prompt determines what comes back:

- A scheduled check returns one line per service. The manager asks `@Claude` to check the service dashboards every morning.
- A single alert's diagnosis comes from replying in that alert's thread and asking Claude to investigate.
- A standing watch compares the alerting dashboard with its last state on a schedule and posts only changes.

Each prompt is a Slack message in the channel that receives the alerts, and all three require a Monitoring connection such as Datadog, Sentry or PagerDuty.